**Q: Web search results in Claude Desktop have little site logos now. Where do they come from, and can I turn off just those?**

They come from Google. Claude Desktop v20.10192.0 (2026-12-29) changed web search results and sources in third-party (3P) deployments to show each site's icon, and the app got the icon from Google by the site's main domain.

The setting named for turning them off was `disableNonessentialServices`, and it was broader than the icons. It also turned off connectors' widgets and other services. If your users rely on widgets from their connectors, weigh that loss before you use the setting to remove the icons.